Step 2 of the `incident-triage-runbook` skill, from the "Ship Your First Managed Agent" workshop in Anthropic's anthropics/cwc-workshops repository, is a timing comparison. Having pulled the last 6 hours of deploys, the agent lines their timestamps up against two metrics for the paged service (the service whose alert fired): `p99_latency_ms` and `error_rate`. The agent then states the gap between the deploy and the moment the metric moved. The runbook's own example of such a statement is "deploy 14:31, p99 moves 14:33".